**Q: Our launch post has to go through legal, and I'd love to catch the obvious problems first. Is Claude Code any use on a document that isn't code?**

Yes. Claude Code can pre-review non-code documents before a formal review. Name the file, list the kinds of problems to look for, and say what review comes next:

```text
review launch-post.md for unsupported claims, missing attributions, and brand-guideline issues and list anything I should fix before it goes to legal
```

That prompt asks for three checks (unsupported claims, missing attributions, and brand-guideline issues) and a list of fixes to make. It serves as a pass ahead of the formal review. Change `launch-post.md` and the checks to suit your own document.